**Following the grader in an outcome-oriented Managed Agents session**

After a client sends `user.define_outcome` to a Claude Managed Agents session, the session runs an iterate loop graded against a rubric. An application that wants to show how grading is proceeding has three received events to use. The beginning of an evaluation appears as `span.outcome_evaluation_start`, progress while it is under way appears as `span.outcome_evaluation_ongoing`, and its finish appears as `span.outcome_evaluation_end`.